Configuration-level filesystem allowlists for local Model Context Protocol (MCP) servers are cooperative boundaries. A well-behaved server respects them, but nothing in the protocol stops a malicious or compromised server from reading whatever its process can reach. Treat them as guardrails for honest servers. Enforcement comes from the isolation layer: a sandbox or container in which the allowed directory is the only filesystem that exists. Combine the allowlist with isolation so the server can see only the mount you chose.